# Runbook: an agent's sessions are failing on Claude Platform on AWS

Use these Claude Console pages when an agent built with Claude Managed Agents misbehaves on Claude Platform on AWS.

**1. Measure the problem.** Open **Agents overview** for the workspace. It reports session counts, error rates, and active time for the workspace's agents.

**2. Narrow it to one agent.** On the **Agents** page, pick the agent and open its **Observability** tab to see its session analytics.

**3. Read what happened.** **Sessions** lists agent sessions with their event history.

**4. Inspect the supporting resources.** Each has a page for viewing and managing it:

- **Agents**: agent definitions
- **Environments**: cloud sandbox configurations for sessions
- **Credential vaults**: vaults for session authentication
- **Memory stores**: persistent agent memory
- **Webhooks**: webhook endpoints

**5. Check request metadata.** **Logs** requires the Admin role. Entries give time, model, workspace, token counts, status, and similar metadata for each request, and they contain no prompts or responses. **Usage** breaks token usage down by model, workspace, and dimension, and a recent request can take a few minutes to show up there.

**If only part of a page works for you.** IAM actions govern whatever travels through the AWS gateway, and some pages use the gateway only in part. **Agents overview** uses it just for the list of agents, so the rest of that page bypasses IAM action checks. **Agents** uses it for everything apart from the **Observability** tab. The same split exists on three other pages: **Workspaces** goes through the gateway except for spend limits, **Rate limits** only for the **Request higher limits** button, and **Compliance** only for the **Compliance API** toggle.